**Prices change. So what prices are the dollar amounts in Anthropic's Claude cost-optimization results based on, and are they actual bills?**

Unless noted otherwise, costs in the "Optimizing for cost and intelligence" guide are US dollars at the list prices in effect when each benchmark ran. One noted exception is the September 24, 2026, Claude Sonnet 5.5 runs, which use that model's current cache-read price instead of its launch price.

As for bills, check the chart's label. A chart marked "notional USD" doesn't report invoices. It takes the token counts of each request and prices them at those rates, so the amount is calculated from usage.